**Refund policy for paid Claude plans**

The refund policy for paid Claude plans starts from a firm default: all payments are non-refundable. There are two exceptions to that default. A payment can be refunded where Anthropic's Consumer Terms of Service expressly provide for it, and it can be refunded where the law requires it. For a payment that the Terms define as refundable, a subscriber can open the support messenger in their Claude account, choose "Claude Refund Request," and follow the prompts that check eligibility.